Mei, a freelance developer, has cloned `anthropics/claude-quickstarts` and wants to try automatic error fixing for a client's app. She is unsure which file to run first and where to look if setup goes wrong.

In the Sentry autofix quickstart for Claude Managed Agents, the entry point is `start.sh`:

```bash
cd managed-agents/sentry-autofix
./start.sh
```

The script installs or updates the Claude Code Sentry plugin and then launches the guided setup in Claude Code. A second file, `.claude/settings.json`, enables that plugin at project scope. The plugin gives the setup conversation an authenticated Sentry MCP connection.

For reading, Mei turns to `CLAUDE.md`. It holds the full setup walkthrough that Claude follows, a debugging table for when something fails, and extensions.